Anthropic models used in Microsoft 365 Copilot come with two stated conditions, according to Anthropic's September 24, 2025 announcement. They are hosted outside Microsoft-managed environments, and they are subject to Anthropic's Terms and Conditions. The models offered at that launch were Claude Sonnet 4 and Claude Opus 4.1, starting with Microsoft's Researcher agent and Copilot Studio.